A plumbing contractor asks for his largest unpaid customer balances. The short list comes back with a total attached, and he assumes that total is everything he is owed.

Trap 1 in the QuickBooks report traps file of Anthropic's Small Business plugin describes this mistake. An aging report, which groups unpaid amounts by how old they are, must be constrained, for example with `top_n`, or it overflows the output limit. The catch is that the `summary` block on a constrained call is computed over only the rows that came back.

That block is not labelled as partial, and nothing in the response says it was truncated, so a subset looks like the whole book. The file's rule is that the constrained call supplies names and ranking, while the true total comes from a separate call for the balance-sheet A/R or A/P line.